**Would a history mismatch be a bug?**

If the answer is always yes, a Claude Fable 5.2 application should keep failing with a 400 when it edits the system prompt, tools or earlier messages and then returns thinking blocks. That is the default, so no setting is needed. While a fix is being written, traffic can continue without the invalidated reasoning, at the risk of more output tokens, which makes this unsuitable for the long term. The control is `thinking.block_binding.prefix_mismatch_behavior`: `"error"` for the first course, and `"drop_block"`, sent with `thinking-binding-controls-2026-08-01` in `anthropic-beta`, for the temporary one.